A controller at a crypto payments company asks Claude Code for a first-quarter ledger export. The request comes back with HTTP 200 and no errors, and she wonders why Claude runs another query instead of announcing that the file is on its way.

The tres-report-create skill in the TRES Finance plugin for Claude Code makes that extra query, Step 1c, mandatory. Claude runs it immediately after every export trigger and before telling the user that anything succeeded. Creating the report is a side effect of a GraphQL query. If the request is slightly malformed, with inline literals instead of variables, a renamed variable like `$ef`, or a missing required param, the TRES BFF (the backend the skill's GraphQL calls go to) returns `200` with `errors: null` and creates no report. Looking up the row by its exact `exportName` is the only reliable proof that it exists.